**I just installed the Semgrep plugin in Claude Code, so I'm finished and it's ready to go, right?**

Not yet. One setup step follows installation. Run this command:

```
/semgrep-plugin:setup_semgrep_plugin
```

It does two things: it configures Semgrep, and it authenticates your account. The plugin's automatic behavior is described as applying once this setup is done. From that point, security scans run in the background whenever code changes, and Claude gets secure coding guidance with each prompt. The order, then, is to install the Semgrep plugin, run the setup command, and carry on working in Claude Code.